The example AI pipeline architecture in the Zoom plugin's AI Integration guide gives each stream from RTMS (Zoom's real-time media streams) a dedicated processor. Audio goes to a speech-to-text stage, with Deepgram named as the service. Video goes to face and OCR detection. The transcript goes to an NLP (natural language processing) pipeline, for which the example names OpenAI GPT. The Zoom plugin is partner-built and lives in Anthropic's knowledge-work-plugins repository.